**A proxy rule that matches too narrowly**

Henrik manages the network for a small design agency. Its proxy has a rule for Claude Code traffic that matches exactly one path, `/v1/messages`. A developer on a Max plan with custom certificate settings reports that some requests no longer get through.

Claude Code 2.1.352 (December 17, 2026) changed Pro, Max and Ultra sessions with custom certificate or TLS settings so that some model requests use paths under `/v1/messages/`. An exact match doesn't cover those longer paths. Proxy rules should match the `/v1/messages` prefix, so Henrik rewrites his rule as a prefix match.

The release also announced a wider change: on January 5, 2027 or later, all paid subscriptions behind a proxy or a custom CA (certificate authority) would send some requests to paths under `/v1/messages/`. The same prefix rule covers them.